**API key or SigV4 for Claude Platform on AWS**

If both an API key and SigV4 credentials are configured for Claude Platform on AWS in a Claude apps gateway, the key wins. It goes out in the `x-api-key` header, and no bearer-token mode exists. For SigV4 without explicit credentials, `auth: {}` draws on the AWS SDK's default credential chain, shared with the gateway's Amazon Bedrock upstream. The field that holds the key, on an `anthropicAws` upstream (Claude Code v2.1.198 or later), is `auth.api_key`.